Playtest notes go in and a revised rulebook comes out of a board-game studio's agent. A designer who knows some Python wants a short script that saves the rulebook to disk, but cannot tell which calls belong under `beta`.

For Claude Managed Agents (beta), the Files API handles retrieval, and the Python SDK splits the work across two namespaces. Listing a session's files uses `client.beta.files` and passes the `managed-agents-2026-04-01` beta header explicitly, because the `scope_id` filter requires it. Uploading and downloading use plain `client.files`.

```python
files = client.beta.files.list(
    scope_id="sesn_abc123",
    betas=["managed-agents-2026-04-01"],
)

content = client.files.download(files.data[0].id)
content.write_to_file("output.txt")
```

`sesn_abc123` stands for the session's ID, and `files.data[0]` is the first listed file. If the rulebook that the agent wrote to `/mnt/session/outputs/` is not listed yet, the script should list again after a short delay.